# Sign-off sheet: four approvals before an EFS workspace is created for a customer

Use this sheet on Claude Platform when an Organization Admin is about to create an Enterprise Frontier Safeguards (EFS) workspace linked to a customer who holds their own Amazon S3 or Google Cloud Storage bucket. The link is made through the customer's approved user profile. During the beta, the Anthropic account team should be consulted before a customer's bucket is attached or their key is registered.

| Approval | What the signer accepts |
| --- | --- |
| One customer only | The workspace's customer can't be swapped or removed. If the workspace and user profile were later reused, the second customer's safety data would land in the first customer's bucket and key. |
| Bucket binding | The first attach that succeeds ties the bucket to your Anthropic organization. |
| Key binding, if there is a key | The attach can't be reversed. Anthropic's record of the key can't be deleted, and archiving the workspace and deleting the user profile doesn't change that. |
| EFS changes | Access Transparency switches on for the workspace and stays on. The signer has read the other EFS changes and the rule against protected health information. |

One check feeds the key row. Anthropic doesn't verify who owns a key, and the owner controls the encryption of your customer's data. Ask the signer to record how ownership was confirmed before the key was added: the AWS account, Google Cloud project or Azure tenant in the returned values must be the customer's, according to your own records or a contact you already trust. Because the attach is permanent, a key from the wrong account can't simply be detached afterward.